**Where's the actual message on a batch result entry?**

*So I'm looping over my Claude batch results in PHP and I'd like the stop reason for each one. Can I just grab it off `$entry`?*

It sits two levels further in, and you should check the outcome first. The pattern for Message Batches in the Claude API PHP SDK is to test `$entry->result->type === 'succeeded'`, then read the message at `$entry->result->message`. The stop reason is a property of that message, `stopReason`.

```php
foreach ($client->messages->batches->resultsStream($batch->id) as $entry) {
    if ($entry->result->type === 'succeeded') {
        echo $entry->customID, ': ', $entry->result->message->stopReason, "\n";
    }
}
```

The `if` skips entries whose type is `'errored'`, `'canceled'` or `'expired'`, so the message is read only on requests that succeeded.